# Decision guide: when ticket-deflector asks the owner before drafting

Ticket-deflector is a skill in Anthropic's small-business plugin (GitHub repository anthropics/knowledge-work-plugins) for drafting replies to a business's customers. Its gotchas reference file names three edge cases where it is most likely to go wrong: matching the owner's voice, flagging data gaps inline, and handling multiple PayPal transactions for the same customer. In the first and third of these, the skill can direct Claude to put a question to the owner.

**Does `../../../shared/voice-profile.md` contain a profile?**

Claude is told to read this file first.

- If it does, Claude drafts in the register the owner really uses. Short and direct owners get brief, direct drafts. Warm and chatty owners get warm drafts that preserve their punctuation quirks.
- If it holds no profile yet, Claude follows the instruction in that file headed "When there is no sample" and asks the owner for three emails they were happy with.

**Did the owner supply those emails?**

If the owner declines, or has nothing handy, Claude is to write in a plain style and say that the draft is un-voiced. Inventing a personality for the owner is what the skill tells it to avoid.

**Do several PayPal transactions match this customer?**

If so, Claude is not to choose the most recent one automatically. The skill has it take three steps:

1. Surface all the matching transactions. The gotchas file's example lists an amount, a date and a status for each, such as "USD 49.00 · 2026-03-14 · Completed".
2. Ask the owner which one the customer's message is about.
3. Wait for the owner's confirmation before writing the draft.